The follow-up user message for a mixed `tool_use` response in the Claude Messages API carries the results of the tools that your code ran while a server tool call is still waiting:

```json
{
  "role": "user",
  "content": [
    {
      "type": "tool_result",
      "tool_use_id": "toolu_01PjgRJLbXrXEMZwDNYLnBqk",
      "content": "Linux demo-host 6.8.0-52-generic x86_64 GNU/Linux"
    }
  ]
}
```

It holds one `tool_result` for each client `tool_use` block and nothing for the waiting server call. In `messages`, it comes after the earlier messages and after an `assistant` message containing the response's `content` without changes.